**Briefing: page density and layout in the initiating-coverage report template**

*Subject.* This briefing covers the layout rules in report-template.md, the initiation report template of the initiating-coverage skill, which ships in the equity-research plugin of Anthropic's anthropics/financial-services repository.

*Premise.* The template describes professional equity research as extremely information-dense and wants every page packed with interspersed text, charts and tables.

*Numeric targets.* Pages should reach 60-80% coverage with minimal white space. Each page should carry 2-4 distinct elements, meaning tables, charts or text blocks. The report as a whole should contain 20-30+ charts, with specific emphasis on revenue by product or segment, revenue by geography, and financial performance trends.

*Placement.* Charts belong inline, embedded within text paragraphs. They are not to be grouped separately, and they are never to occupy standalone pages.

*Orphaned sections.* An orphaned section is a section header appearing alone, or a single chart or table sitting on its own page. The template forbids both and says always to combine elements. Its own example is a "Financial Snapshot" placed on page 6 by itself, which should instead be integrated with the surrounding content.

*Density inside the charts.* The same aim applies within each graphic. The chart style guidelines ask for high information density, meaning efficient use of chart space, and for annotations that highlight key insights. They call for a mix of chart types for visual interest. Tables may carry sparklines, which are small inline trend lines, where appropriate.